**Q: I grouped skill usage by product, and the list-price column is empty for every chat row. Where did it go?**

Chat rows never have one. In the Claude API's Get Skill Usage endpoint, `attributed_list_price` (the list-price value of requests attributed to a skill) comes only from request-level attribution in Claude Code, Cowork and Office Agent. Usage in claude.ai chat carries no request-level attribution and contributes nothing, so the field is null on `chat` product rows in a request like this one:

```
GET /v1/organizations/analytics/skills?date=2026-07-01&group_by[]=product
```

Ungrouped rows leave chat out too. They cover only the Claude Code, Cowork and Office Agent share, and they are null when no attributable usage exists. The endpoint needs a Claude Enterprise plan and the `read:analytics` scope.